**Glossary: five terms behind an on-demand self-hosted worker**

Claude Managed Agents offers environments with `config.type: "self_hosted"`, in which the agent loop stays with Anthropic and tools execute on infrastructure you control. The terms below describe a worker for such an environment that starts only when work arrives. Identifiers are from the Python SDK's `client.beta` namespace unless marked otherwise.

**Wake event.** The webhook event `session.status_run_started`. Registering a webhook for it is the alternative to keeping a worker polling around the clock.

**Verification.** The first thing done with an incoming delivery, performed by `client.beta.webhooks.unwrap()`. The acknowledgement follows it, and the queue work starts after that in a background task.

**Drain.** A pass over the environment's work queue that claims items until none remain and gives each one to `handle_item()`. It belongs to the background task and never to the HTTP request.

**Work poller.** One of two helpers under `client.beta.environments.work`. Calling `poller(...)` produces an iterator of work items that have been claimed.

**Worker.** The other helper. `worker(workdir="/workspace")` returns an object whose `handle_item` method services a single claimed item. TypeScript spells the pair `worker({workdir})` and `handleItem`.

Two behaviors of `handle_item` explain what a drain leaves out. The method force-stops the item on its own, which is the reason for giving the poller `auto_stop=False`. It also passes over work items that are not sessions, so a test on `work.data.type` would be redundant in the loop.

Put in sequence, the terms read as follows: the wake event arrives, verification runs, the delivery is acknowledged, and a background drain moves items from the poller to the worker.